**If the agent heads the wrong way mid-run, my only option is to kill it and restart, right? I'm using the hooks from anthropics/cwc-long-running-agents.**

Restarting isn't necessary. The repository includes two operator-control hooks for watching or intervening mid-stream, and one of them exists for redirection.

`hooks/steer.sh` surfaces the contents of `STEER.md`, located at the project root, to the agent once and then clears it. Put your correction in that file and the run is redirected without a restart.

`hooks/kill-switch.sh` covers the case where you want the work to halt. It stops every tool call for as long as a file named `AGENT_STOP` exists at the project root, which you can create with `touch AGENT_STOP`.